An invoice-processing tool built on the Claude API extracts totals and vendor names. Its current prompt scores 97% on the team's test set, and the developer plans a week of prompt revisions to find a better one.

Anthropic's eval health checklist asks him to check difficulty headroom first, which means looking at the spread of existing results to see how much room for improvement the eval can show. When the baseline (the current configuration) already scores about 95% or higher, the eval cannot discriminate at the top.

A hillclimb, the repeated cycle of changing a prompt or configuration and rescoring it, will then mostly move cost or latency. That outcome is still useful for an invoice pipeline. He should tell his team in advance that the week is likely to yield a cheaper or faster setup, since a 97% baseline leaves little quality gain for this eval to detect.